**Q: Response hit `max_tokens` with resumption enabled. Where's the token?**

Look in `stop_details.resumption`. With Resumable Messages, a Claude API beta enabled by the `resumption-2026-10-08` header, a paused response puts the resumption token there. The relevant fields look like this:

```json
{
  "content": [{ "type": "thinking", "thinking": "", "signature": "EqQBCgIYAhIM..." }],
  "stop_reason": "max_tokens",
  "stop_details": {
    "type": "max_tokens",
    "resumption": { "type": "available", "token": "Er0BCkYIBxgC..." }
  }
}
```

The type `available` tells you the turn can be continued, and `token` is the value for your next request. The `content` array holds the blocks that finished before the pause. Here a `thinking` block completed, and the limit was reached inside a `text` block, so that text block is absent from `content`.